**Q: My understanding is that Pelanor is purely reactive, so Claude says nothing about costs until someone types a question. True?**

That is mistaken. According to Anthropic's case study on Pelanor's cloud cost platform, Claude also monitors automatically for cost anomalies and generates detailed explanations without being asked. When costs spike, customers receive reports explaining what happened, why it happened and who to contact. The case study says this eliminates the need for manual root cause analysis, the work of tracking a spike back to its origin by hand. It does not specify which Claude version runs the monitoring, though it names Claude 3 Opus and Claude 4 Opus as models Pelanor adopted.